**Review briefing: exact values in the web tool settings of `anthropic_beta_bedrock_agent`**

Several web tool attributes of `anthropic_beta_bedrock_agent`, the Anthropic Terraform provider's resource for a Managed Agents agent on Amazon Bedrock, have strict formats. A reviewer reading the configs under `tools.agent_toolset_20260401.configs` can check the following points.

**Tool names are case-sensitive.** Under `web_fetch.url_sources.server_tool_results`, which selects the server tool results that may supply URLs to fetch, the lists `only.tools` and `except.tools` need a `name` string in every entry. Names are compared exactly, so "Web_Search" does not match "web_search".

**`user_input` has two options.** This attribute of `web_fetch.url_sources` governs whether URLs written in user messages may be fetched, and it offers `all` and `none`. The `only` and `except` lists that `server_tool_results` accepts do not exist for it.

**Domains are hostnames, not URLs.** An entry in `web_search.allowed_domains` or `web_search.blocked_domains` carries no scheme and no port. "ads.example.com" is the expected form, and a path suffix may be appended. Sixty-four entries is the limit for each list. An empty list is rejected and should be replaced by omitting the field.

**Location codes follow standards.** `web_search.user_location` is the approximate user location that localizes search results. Its `country` field expects two uppercase letters from ISO 3166-1, and its `timezone` field expects an IANA identifier such as "America/Los_Angeles". The `city` field takes a city name and `region` takes a region or state name. Any of the four strings may be left out.